**Matching pairs: Claude Fable and Claude Mythos at the same version number**

Claude Fable and Claude Mythos share the version numbers 5, 5.1 and 5.2, but their support for async tools differs by platform. Async tools are the Messages API feature that keeps a slow custom tool call open so that Claude can go on working until the result arrives.

Two things hold for all six models. The Claude API, both Claude Models on Google Cloud offerings (Anthropic managed and Google managed) and Microsoft Foundry (hosted on Anthropic) list them all, and Microsoft Foundry (hosted on Azure) lists none. The differences are on AWS.

**Version 5.** Claude Fable 5 is listed on all three AWS offerings: Amazon Bedrock, Amazon Bedrock (bedrock-runtime) and Claude Platform on AWS. Claude Mythos 5 is listed on Amazon Bedrock alone, with no entry on bedrock-runtime or Claude Platform on AWS.

**Version 5.1.** Claude Fable 5.1 has the same reach as Claude Fable 5, which is every platform with async tools except Azure-hosted Foundry. Claude Mythos 5.1 is on both Bedrock offerings and is missing from Claude Platform on AWS.

**Version 5.2.** Amazon Bedrock lists neither model. Claude Fable 5.2 is on Claude Platform on AWS and bedrock-runtime, and its availability across all platforms is exactly that of Claude Opus 5.6. Claude Mythos 5.2 is on bedrock-runtime only among the AWS offerings.

At each version, the Fable model is listed everywhere the Mythos model is, plus at least Claude Platform on AWS. Every bedrock-runtime listing carries two limits: InvokeModel is the only route, with Converse excluded, and AWS GovCloud isn't covered.